**Moving Claude Fable 5.2 requests into a batch: the parameter to remove**

Developers converting individual `claude-fable-5-2` calls into Batches API requests need to drop one setting. Individual calls often name a second model that takes over when the first refuses, written in the Python SDK like this:

```python
fallbacks=[{"model": "claude-opus-4-8"}]
```

That argument is the beta server-side refusal fallback parameter, `fallbacks`, and it is rejected by the Batches API. Server-side rescue of refused requests is not an option for batched work on the Claude API.